`web_search`, a tool available to Claude Managed Agents (beta) agents, has an `allowed_domains` setting (`allowedDomains` in Java and PHP, `AllowedDomains` in C# and Go). When the cloud environment uses `limited` networking, making the tool search particular sites involves two lists. Each site goes in the environment's `allowed_hosts`, which applies to `web_search` in that mode, and also in the tool's `allowed_domains`, which makes the tool search those sites. The first entry has a wider effect than the second: a host placed in `allowed_hosts` is open to the sandbox as well.